**Can Claude Cowork have the cloud cost report ready before I open the console?**

Yes, with a scheduled task. Either ask Claude to set one up or open Scheduled in the sidebar. Assuming you have saved your analysis as a custom skill named /cost-anomalies, prompt:

```
Set up a scheduled task for every Monday at 7am: if a new month's billing export is in Infra/cloud-cost, run /cost-anomalies against it, write the anomaly report to that month's folder, and put the one-line summary for the infra channel at the top.
```

The skill runs on the first Monday after the new export is in the folder. If that folder is on your computer, keep the computer on and awake with the Claude desktop app open.